**When a reworded answer still counts as right**

A museum's web developer tests a visitor Q&A assistant by comparing its replies with reference answers character by character. Good replies fail whenever they say the same thing in other words.

Grading by substance solves this, and the end-to-end evaluation in the Claude Cookbook's Retrieval Augmented Generation (RAG) guide (July 2, 2024) works that way. A judge model, Claude 3.5 Sonnet in the recorded run, reads the system's Generated Answer next to the reference Correct Answer. It marks `is_correct` as true when the substance matches, nothing contradicts the reference and no critical information is missing.

Different wording did not count against an answer in that run, and neither did extra detail that was consistent with the reference. One answer about streaming added that `message_start` contains a Message object with empty content, and the judge still passed it because the core sequence of events was identical.